Four questions, taken in order, shape the month-end packet in Anthropic's small-business plugin. It opens with what the month was, moves to what the books say, then covers what the next 90 days look like off those books, and ends with what is still open. Claude is told to merge the parts into this sequence rather than staple them together, a rule set by the close-month skill.